Over several months, a lab manager has added protocol notes, ordering rules and report formats to the instructions that Claude reads in all of her chats. The block has grown long, and most of it has nothing to do with any given question. She wants something less all-or-nothing.

The block she has been extending is her global instructions, which she writes and which are in every chat. Claude offers three more flexible ways to give it standing instructions:

- **A folder with files that Claude can reference**, for context it should access selectively. Her protocol notes fit here.
- **A skill**, a set of standing instructions she can trigger when helpful. Her report format is one kind of job and suits a skill.
- **Claude's memory**, in which Claude takes notes on important things she shares and includes them in its context, provided memory is turned on.